"Our competitor shipped the same thing and nobody complained," a founder tells her counsel. "Why can't we?"

Counsel's draft from the `feature-risk-assessment` skill, in the Product Counsel plugin (`product-legal`) of Anthropic's `claude-for-legal` repository, treats this argument in its precedent section. That section asks whether another company has done something similar and what happened. If nothing bad happened, the skill calls that "useful, not dispositive," meaning it informs the analysis without settling it. If something bad did happen, the questions are what was different about that company's situation and whether it applies here.

The skill also warns against overweighting precedent. Regulators change priorities, and one company getting away with something doesn't mean the next one will. Any cases or enforcement actions cited are AI-generated, so counsel must verify them in a legal research tool before a decisionmaker sees the document.